**Programmatic tool calling: the wait for a tool result**

Programmatic tool calling on the Claude Messages API lets Claude's code call your tools, and the code waits about 4 minutes for each result. These calls can't be async, so `status: "running"` isn't an option. For longer work, send a final result within that time that says the work continues, and let Claude get the output from a later tool call:

```json
{ "type": "tool_result", "tool_use_id": "toolu_01", "content": "Job 12 continues. Get its output with a later tool call." }
```